A website with no API can still be automated from Claude Code, because Claude can drive your browser and work with the sessions in which you are already logged in. The same ability covers filling in forms and testing a web app. The feature that provides this browser control is the Claude Code Chrome integration.